**What learners build in AI Fluency for Scientists (beta)**

AI Fluency for Scientists (beta) on Claude Academy has learners build three things. The first is a workspace where Claude already knows their research, so they stop explaining it. The second is an agent that finds the new papers in their field and reports to them every week. The third is a five-task benchmark that shows whether a new model is better at their work.